# How the Zoom Plugin's Example Router Turns a Prompt into a Handoff

The partner-built Zoom plugin in Anthropic's knowledge-work-plugins GitHub repository includes a routing implementation reference for its `zoom-general` skill. It is a concrete TypeScript model for sending a complex developer query from `zoom-general` to a specialized Zoom skill. The model assumes Node.js 18+ and TypeScript 5+. A free-form developer prompt goes in, and a deterministic handoff contract comes out: a primary skill, chained skills, a rationale, and follow-up questions if they are required.

Routing starts with signals, which are boolean flags for the kinds of intent found in the prompt. `detectSignals` lowercases the query and fills in 19 of them, using a small substring helper:

```ts
const hasAny = (q: string, words: string[]): boolean => words.some((w) => q.includes(w));
```

The `webhooks` signal, for instance, turns true on "webhook", "x-zm-signature", "event subscription" or "crc", and `oauth` turns true on "oauth", "pkce", "authorization code", "account_credentials" or "token refresh".

The exported entry point, `routeComplexQuery(query)`, calls `detectSignals`, `pickPrimarySkill`, `buildChain` and `validateDecision` in that order and returns this shape:

```ts
export interface RouteDecision {
  primarySkill: SkillId;
  chainedSkills: SkillId[];
  confidence: number;
  rationale: string[];
  needsClarification: string[];
  warnings: string[];
}
```

Three strings make up `rationale`: `primary=` followed by the chosen skill, `signals=` followed by the JSON of the signals, and `chained=` followed by the comma-joined chain, or `none` when the chain is empty.

The `confidence` value depends only on how many signals are true. `confidenceFromSignals` returns 0.9 for four or more, 0.78 for two or three, 0.65 for exactly one, and 0.5 when none fired.